**"Anthropic-managed execution" sounds like marketing. Concretely, which jobs does Anthropic take on in programmatic tool calling?**

Three jobs: container management, code execution and secure tool call communication. Programmatic tool calling lets Claude write code that calls your tools, and Anthropic's version is sandboxed execution delivered as a managed service. The code runs in an opinionated Python environment tuned for Claude, and the accompanying instructions are optimized for Claude as well. The setup is safe and secure by default.

You still supply your tool definitions and answer the tool calls that Claude's code makes. You also need a supported model, such as Claude Opus 5.6, a supported platform, such as the Claude API, and the code execution tool at version `code_execution_20260120` or later.